**How much does the Haiku advisor prompt improve coding results?**

*Before I rewrite my system prompt, are there numbers? I run Claude Haiku 4.5 as the executor with the beta advisor tool on the Claude API.*

There is one coding figure. Anthropic's alternative prompt for Haiku executors pushes the model to consult the advisor (the stronger model that reviews its transcript) before making changes. On an internal coding benchmark, Haiku pass rates rose by roughly 7.5 percentage points compared with the tool's built-in default guidance.

The tested text was a close variant, not the exact published wording. The prompt's "Hard rule" demands an advisor call before the first `write_file`, `edit_file` or state-changing bash call, and the sentence exempting read-only commands (`ls`, `cat`, `grep`, `find`) was added after the measurement was taken.